**I'm writing the lookup tool for a Claude Managed Agents build. How should I flag the hits it returns, and can I render footnotes from the agent's message events afterwards?**

Return each hit as a `search_result` block inside the tool result, which is the only place Managed Agents accepts that block type, and set `citations.enabled` to `true` on every one of them:

```json
{
  "type": "search_result",
  "source": "https://docs.company.com/troubleshooting",
  "title": "Troubleshooting Guide",
  "content": [{"type": "text", "text": "If you encounter timeout errors, first check the configuration settings."}],
  "citations": {"enabled": true}
}
```

The footnote plan won't work as described. `agent.message` events in Managed Agents don't include citations, even when every block has them enabled, so a renderer that reads citations from those events will find nothing there.